**Getting access to set Claude Console spend limits by API**

A Claude Console organization that wants to cap spend programmatically, for the whole organization or for one workspace, asks its Anthropic account team for access, because that capability is an early access preview. Two rules hold for such caps: they run on a monthly period, and they always have an amount. They correspond to the `organization` and `workspace` scope types of Set Spend Limit, the beta Claude API method at `POST /v1/organizations/spend_limits`.